With office and server addresses locked in, the backend developer of a chess-coaching site considers the Claude API keys safe and deletes "review key lifetimes" from the backlog. A colleague points out that a key copied today would still work next year from any listed network.

The colleague is right. IP allowlisting (beta) restricts where a key works and says nothing about how long it works. A Claude Platform organization has two ways to add a time limit: set a short key expiration, or move to Workload Identity Federation, which replaces keys with short-lived tokens. Doing either is safer than relying on the allowlist alone. The allowlist still checks requests made with those tokens on covered endpoints.

Claude Enterprise differs on one point: an Enterprise Admin API key in a Claude Enterprise organization doesn't expire.